**Acceptance criteria for a Rust utility that manages an EFS bucket**

The utility calls the Admin API through the Anthropic Rust SDK to register, check, and attach a Google Cloud Storage bucket. The bucket serves as customer-owned storage under Enterprise Frontier Safeguards (EFS), a beta program. The work is accepted when each criterion below holds.

1. **The Admin API methods are available.** The dependency was added with the `admin` feature, which turns those methods on:

   ```bash
   cargo add anthropic --features admin
   ```

2. **The credential meets both requirements.** The access token has the `org:admin` scope, and the account that owns it has the admin role.

3. **A 401 error leads to a fresh token.** Because the token is short-lived, the utility tells the operator to get a new one when a request returns 401.

4. **The beta value is supplied where the SDK omits it.** On requests about an External Storage, meaning Anthropic's record of the bucket, the SDK sends `anthropic-beta: efs-2026-10-01` unprompted. On workspace requests that set `inference_data_privacy`, such as attach and detach, it doesn't. Those calls pass `efs-2026-10-01` to the SDK themselves.

5. **Refusals are reported with their error code.** The utility calls `error_code()` on the API error. It doesn't search the error's text, because in Rust that text doesn't hold the response body. Logic copied from a Python, TypeScript, C#, Go, Java, PHP, or Ruby tool needs rewriting on this point: in those seven SDKs the error's text includes the full body, and developers find `error.details.error_code` there.